A regional logistics company keeps its shipment-tracking tools on an internal server with no public address. The developer wants Claude to look up parcels through those tools, and the only plan so far is opening a firewall port to the internet, which the network team dislikes.

MCP tunnels on Claude Platform fit this case. MCP is the protocol through which a server offers tools to Claude, and a tunnel lets Claude call a private MCP server while nothing is listening on a public port. In the local Docker Compose quickstart, the machine running the tunnel needs outbound internet access.

The feature is in research preview on Claude Platform, so the developer first requests access at https://claude.com/form/mcp-tunnels. Once access is granted, the tunnel itself is created in the Claude Console.